**Q: I keep seeing "billing account" in Claude for Government. I assumed it's something I create and top up myself as the tenant admin. Is that right?**

No, Anthropic handles both of those steps. In Claude for Government, a billing account is a funding pool that Anthropic sets up for your tenant. It holds a dollar balance of credit, and Anthropic adds credit to it as part of your agency's procurement.

Your role as a tenant administrator is to watch and control how that pool is used. The Billing page shows each account's available balance and lets you set spend caps that limit what a single organization can draw. The balance goes down through usage on self-managed seat tiers, which draws directly from the billing account.